To make an automated prompt refer to the event that triggered it, a workflow inserts GitHub context variables. The repository name comes from `${{ github.repository }}` and the triggering user from `${{ github.actor }}`. A PR's number, title and description come from `${{ github.event.pull_request.number }}`, `${{ github.event.pull_request.title }}` and `${{ github.event.pull_request.body }}`, and its base and head branches from `${{ github.base_ref }}` and `${{ github.head_ref }}`. Issue numbers use `${{ github.event.issue.number }}` and comment text `${{ github.event.comment.body }}`. Claude Code Action's `prompt` input accepts any such variable, though its documentation advises passing only numbers, especially in public repositories.